**Removing Anthropic's record while keeping the bucket**

You can drop Anthropic's record of a customer-owned storage bucket without your Google Cloud project losing the bucket or Anthropic's grants. In Enterprise Frontier Safeguards (beta), the Claude Console calls that record a storage destination. When its status reads **Ready** or **Needs setup**, find it in the **Storage destinations** list, open the menu on its row, and choose **Delete**.